**I exclude `project` from `--setting-sources`, and I remember path-scoped rules still loading anyway. Is that still the case in Claude Code?**

That was the behavior of older versions. Project rules, the markdown instruction files in `.claude/rules/`, are skipped when you exclude `project` from `--setting-sources`.

Before Claude Code v2.1.211, there was a gap: rules that load on demand were loaded even with `project` excluded. That group included path-scoped rules, meaning those with a `paths` frontmatter field, and rules in nested `.claude/rules/` directories. If you still see such rules appearing despite excluding `project`, check whether you're running a version earlier than v2.1.211.